**Session picked up, first message unanswered**

In a Claude Code self-hosted environment (public beta for Team and Enterprise plans), a runner in your network can accept a cloud session and make other requests without trouble, yet Claude says nothing in reply to the opening message. That message travels on one long-lived streaming response from Anthropic, so anything that holds the response back or closes it before passing data along stops delivery. When your runners connect to `api.anthropic.com` through a proxy, suspect the proxy as a possible cause.